Aiko, a machine learning researcher, already follows her lab's spending in a spreadsheet that she updates daily. The messages about cost that Claude Code shows tell her nothing new, and she would like to work without them.

The environment variable `DISABLE_COST_WARNINGS` handles this. Set to `1`, it disables cost warning messages in Claude Code. For a single terminal session, Aiko exports it before launching and prints it to confirm, since the assignment itself shows no output:

```bash
export DISABLE_COST_WARNINGS=1
echo $DISABLE_COST_WARNINGS
claude
```

To apply it every time `claude` runs, she can instead add `"DISABLE_COST_WARNINGS": "1"` under the `env` key in `~/.claude/settings.json`.